# How to supply meeting materials to the corporate-legal board-minutes skill

The board-minutes skill, part of the corporate-legal plugin in Anthropic's claude-for-legal GitHub repository, builds a draft of board or committee minutes from the documents the meeting used. Step 3 of the skill, titled Materials, works as follows.

1. **Share the agenda and pre-reads.** The skill tells Claude to ask for the agenda, any pre-read materials, and any board slides or management presentation. These documents are the source for the agenda items and for any resolutions. A polished agenda is not required, since the skill says even a rough one is enough to structure the minutes.

2. **Check what was extracted.** Claude is instructed to pull four things from the agenda and slides:
   - the agenda items, in order
   - any resolutions proposed, found by looking for approval language such as "approve," "authorize," "ratify," "adopt" and "elect"
   - any exhibits referenced, such as management presentations, financial reports, legal memos and valuations
   - any votes expected

3. **Expect summaries drawn from the slides.** Where materials were provided, the discussion summaries come from the slides and the management presentation. The draft records that the board "received and reviewed" a presentation and then summarizes what the presentation covered.

4. **If nothing was distributed, state the agenda items yourself.** Claude is told to ask for the items verbally and proceed without discussion content. Each gap is filled with this marker and flagged clearly:

```
[PLACEHOLDER — summarize discussion here]
```

The skill's instruction on that last case is direct: "Do not fabricate discussion content." A draft made without materials therefore has an agenda structure but leaves the account of the discussion to be filled in.